# Questions and Answers: Entities in the Compliance Tracker

These answers concern the entity-compliance skill in Anthropic's claude-for-legal corporate-legal plugin, which keeps filing deadlines in a YAML file named `compliance-tracker.yaml`.

**Where does the list of entities come from?**
From the entity table under `## Entity Management` in the plugin's `CLAUDE.md`. If the org chart upload at cold-start, the plugin's first-run interview, populated that table, the skill's Initialise mode (Mode 1) uses it directly. If not, Claude is to ask the user to run the cold-start module or provide the entity list.

**When does Initialise run?**
It runs when there is no tracker yet, or with `--rebuild` to regenerate the tracker from scratch.

**What is stored about each entity?**
The record has a `name`, a `type` (Corporation, LLC, LP or other), `state_of_formation`, `formation_date`, a `status` of active, dormant or dissolving, a `registered_agent` (CT Corp, National, in-house or other) and `notes`. A nested `jurisdictions` list follows.

**Must a manually described jurisdiction be re-entered for each new entity?**
No. The description is saved in the `custom_jurisdictions` block with `jurisdiction`, `jurisdiction_type` (US state, Canada province, EU member state or other), its filings (`type`, `due_basis`, `typical_fee`, `notes`), `added_by: "manual"` and `added_date`. It governs all entities in that jurisdiction, and future `--init` runs and entity additions use it automatically.

**Why does an international entity show no calculated due date in the report?**
International entities with a local agent are flagged `agent_managed: true`. Report mode lists them separately, with a note to confirm status with that agent.

**What else is asked about international entities?**
Besides whether a local filing agent or registered office agent handles compliance, Claude is to ask about group-level reports, for example country-by-country reporting, beneficial ownership registers or economic substance filings.